Simpler procurement and consolidated AI spend are the two goals Anthropic states for letting organizations buy third-party solutions with money they have already committed to Anthropic. Under this arrangement, part of an existing Anthropic commitment can go toward Claude-powered products built by Anthropic's customers. The place where those purchases happen is the Claude Marketplace, which features Claude-powered tools for enterprise buyers.